**How to Pay for Claude Usage in Major with Linked Billing (Beta)**

Major is listed on the Claude Marketplace under "Enterprise App Building | Powered by Claude," as a product for building dashboards, automating workflows, and running agents on company data under IT governance. Claude powers both its builder and its agents, working with a company's data, documents, and existing systems. Major supports linked billing, a beta arrangement in which Anthropic bills the customer for the Claude usage in Major.

**Step 1: Check eligibility.** Find out who bills your Claude Platform organization. The listing's condition for linking is that Anthropic bills the organization directly.

**Step 2: Link the organization.** If the condition is met, you can link your Claude Platform organization in Major. Anthropic then bills you for the Claude usage there.

**Step 3: Settle how the usage is paid.** Two options exist. You can use an existing Anthropic commitment, or you can pay as you go.

**Step 4: Account for credits.** Some credits can't be used with linked billing, so holding credits does not guarantee that they will cover Claude usage in Major.

**Step 5: Plan for Major's own charges.** Any subscription that Major charges is billed separately from the Claude usage that Anthropic bills.

A company that links its organization and also pays a Major subscription is thus billed for two separate things: Claude usage, by Anthropic, and the subscription.